**Checking, separating and marking before passing on ZDR**

To give zero data retention (ZDR) to the right customers on the models where Anthropic requires eligibility, a company on Claude Platform begins by testing each customer against Anthropic's criteria. Comparing its customers with Anthropic's eligibility list, on its own systems, is one way to do so. Next, the company splits traffic from eligible customers away from the rest. Marking eligible customers happens after user profiles have been created. Together these steps form the end-customer ZDR eligibility workflow.